Closing a case, reporting an adverse ruling, or explaining that the clinic is unable to help are messages that require thought, which a template cannot supply. In a law school clinic using the legal-clinic plugin from Anthropic's claude-for-legal repository, bad news of this kind is flagged for the professor. It is excluded from the client-letter skill, whose templates cover only routine correspondence such as appointment confirmations, document requests and brief updates.